In-house employment counsel often need to know which open employee leaves demand a decision or action before a hard legal deadline passes. Anthropic's anthropics/claude-for-legal repository on GitHub addresses this in its Employment Counsel plugin, whose directory name is `employment-legal`. One of that plugin's skills checks all open leaves with hard legal deadlines and filters the results down to those needing attention. That skill is called `leave-tracker`.